**`SessionStore` is mandatory for hybrid sessions**

`SessionStore` is the Claude Agent SDK adapter that mirrors session transcripts to durable storage. In the hybrid session pattern, where ephemeral containers spin down when idle and spin up when the user returns, it is required, not optional. Shutting a container down with no `SessionStore` configured loses the transcript along with the container. The related setting is the hosting provider's idle timeout, which should be tuned to how frequently you expect users to return.